A 20 KiB token, a token with no subject, and a token whose header names a key the issuer does not list are all refused when exchanged for an Anthropic access token. The size limit is 16 KiB, the `sub` claim is required, and the header `kid` has to match a key in the issuer's JSON Web Key Set (JWKS). These three checks apply to the `assertion` JWT in Claude Platform's Workload Identity Federation.